**Goal: login and logout events for a single org from the Compliance API Activity Feed. Filtering on the org ID should do it, right?**

That filter is the wrong tool for this job. When a request to `GET /v1/compliance/activities` includes `organization_ids[]`, the response omits activities that belong to an account, meaning events that aren't tied to an organization. The way to read one organization's sign-ins and sign-outs is through the credential: make the call with a key restricted to that organization. Like any key that reads the Activity Feed, it needs the `read:compliance_activities` scope.